The geometry estimate is one of the handoff contracts in the claude-for-manufacturing plugin, which lives in the GitHub repository anthropics/claude-plugins-official. A handoff contract defines the shape of data that one skill emits and another consumes. This one, at contract version 1, is emitted by the `rfq-to-quote` skill at its design step (step 7), or typed by hand by an estimator. Its consumer is the `quote-build` skill, which reads it at the hours step. The contract belongs to Chain 1, RFQ to quote, and covers steps 7 to 9.